Marco maintains one of the plugins bundled with Claude Code. Some sessions end a second or two after his plugin records an event, and he wonders whether those events ever leave the queue, since analytics rows normally go out in batches a few seconds after the first is queued, or at once when a hundred wait.

Claude Code's `telemetry` mod, the built-in plugin that turns `$.telemetry` calls into first-party analytics rows, handles this with a lifecycle hook. It hooks `session.end` to send the rows that still wait, so a short session's queue gets its send attempt when the session closes.

The mod also hooks the opposite end, `session.start`, for a different purpose: to learn whether a person is at the prompt. Each row carries the session's interactivity among its fields.